**Counting agents in a fan-out**

A workflow's agents are not listed by name by the Claude Code engine, yet the code-modernization plugin's early-access live pane still counts them, because its criterion is any agent loop that makes a tool call. From that tally it reports the number active and the number done, along with the current activity of the most recent agents. This display is called the fleet view.